Running `mcpdo connect` in MCP Inspector v2 automatically starts a background process that holds connections open, and that process keeps a small set of files in one place. Its daemon directory, `~/.mcp-inspector` by default, receives a socket, a lock, a token file and a log. Their names are `mcpdod.sock`, `mcpdod.lock`, `mcpdod.token` and `mcpdod.log`, after the `mcpdod` daemon that writes them. Only macOS and Linux get the socket file, because on Windows clients reach the daemon through a named pipe.